**Deployed is not the same as served**

Putting a certificate from a new certificate authority (CA) in place on a Claude Enterprise MCP tunnel does not yet clear the way for testing, when the server certificate is one you supplied. Each Helm cluster still needs a rollout restart, and each Docker Compose host needs a confirmed reload or recreated containers. A tool call through the tunnel is the test, and it runs once all installs present the new certificate. The intervening step is titled "Stop serving the old certificate."